Parsing an exception's text is unnecessary when you want to know why a Python Agent SDK (`claude-agent-sdk`) run ended in an error result. The fields of the result message are available as attributes: `subtype`, `result`, `api_error_status`, `terminal_reason`, `session_id`, `errors` (an empty list if none were reported) and `data` (the raw result message payload). They belong to `ResultError`, which needs SDK version 0.2.140 or later.

```python
def report(e: ResultError) -> None:
    print(e.session_id, e.subtype, e.terminal_reason)
    print(e.api_error_status, e.result, e.errors)
    print(e.data)
```